An operations lead at a grocery chain has finished scoring the company's preparedness for AI. The total is 23, with some solid areas and some weak ones, and he is unsure whether to start trials now or repair the weak areas first. The readiness matrix in Anthropic's Enterprise AI Transformation Guide, which rates eight dimensions from 1 to 6, says to do both at once. Its scoring guide labels 16-29 points Moderate Readiness and advises such an organization to "Begin with 3-5 strategic pilots while addressing foundational gaps." At 23 points, he would choose three to five pilots for their strategic value and work on the foundational gaps alongside them. Moderate Readiness is the middle band, between Building Readiness at 8-15 points and High Readiness at 30-48.